**Q: Claude Sonnet 5.6 is cheaper per token than Sonnet 4.6, so I can just multiply our current token counts by the new price, correct?**

That estimate would be off. The price per token is lower than on Claude Sonnet 4.6, but the same text produces about 30 percent more tokens on Claude Sonnet 5.6. Compare token usage on a few whole requests, a step that applies from every starting model.

Code from Claude Sonnet 4.6, Sonnet 4.5, Sonnet 4, or Haiku 4.5 should budget for more text tokens and more image tokens. If you come from one of those four models and have code that rescales image coordinates, update that code as part of the migration.